**If we send one low-traffic service through Claude Models on Google Cloud (Anthropic managed) as a pilot, what happens to the rest of our traffic and billing on the Anthropic organization we already have?**

Both continue as before. The existing organization and the new one for Claude Models on Google Cloud (Anthropic managed) are independent and can serve traffic in parallel. Your existing organization keeps its current billing, and you can move workloads gradually on your own schedule.

Two checks belong ahead of any shift in production traffic. Look at the rate limits for Claude Models on Google Cloud (Anthropic managed), and confirm in its feature support list that the features your code uses are supported.